When a meeting takes place online on Microsoft Teams, Google Meet, or Zoom, a user may want Meeting.ai to join it, record it, or take notes. They might instead ask to have a recording transcribed, to learn whether one is done, or to stop one. The Meeting.ai plugin in the Claude marketplace directs such requests to its meeting-ai-record-meeting skill.